**When would I send a system message to a running agent session?**

*I keep seeing `system.message` among the events for Managed Agents. I already write a system prompt on my agent and steer it with user messages, so what is this one for?*

It covers the case where the agent needs updated system-level guidance after the session has begun. In Claude Managed Agents (beta), typical uses are:

- switching the agent to a different persona
- revising its constraints
- supplying context that your application fetched at runtime, such as the user's current timezone

The `user.*` events start a session and steer it, while `system.message` appends privileged system-level context. That context holds for the accompanying turn and every turn after it. Your agent's top-level system prompt is not replaced. The agent's primary model must support mid-conversation system injection, or the event is rejected.